**Q: Encoding every Zoom video frame as PNG just to show it in WPF seems wasteful. Is there a faster route?**

The Zoom plugin's UI Integration Guide for Zoom Video SDK Windows (Anthropic's knowledge-work-plugins repository) offers writing directly to a WPF `WriteableBitmap` as a higher-performance alternative to the PNG-stream conversion. You create the bitmap, call `Lock()`, write pixels in an `unsafe` block through `BackBuffer` and `BackBufferStride`, then call `AddDirtyRect`, `Unlock()` and `Freeze()`, which makes it thread-safe. The guide demonstrates this in `CreateErrorBitmapSource`, which fills an image with red; its pixel loop is abbreviated here:

```csharp
var writeableBitmap = new WriteableBitmap(width, height, 96, 96, PixelFormats.Bgr24, null);
writeableBitmap.Lock();

unsafe {
    byte* backBuffer = (byte*)writeableBitmap.BackBuffer;
    int stride = writeableBitmap.BackBufferStride;
    // write pixels
}

writeableBitmap.AddDirtyRect(new Int32Rect(0, 0, width, height));
writeableBitmap.Unlock();
writeableBitmap.Freeze();  // Thread-safe
```